"All same prediction" is the troubleshooting entry in `label_transfer.md` for the case where scANVI gives every query cell an identical cell type label. The file is the label transfer reference in the scvi-tools skill of Anthropic's bio-research plugin, and the query is the unannotated dataset being mapped onto an annotated reference. The cause it lists is "Query too different". Its solution has two parts: check data quality, and try a different reference.